**Passing `AGENTS.md` to Claude as a tool result**

To put a file like `AGENTS.md` before Claude on a preserved thinking model without waiting for Claude to request it, your code can supply both sides of a tool exchange. The Claude API conversation needs a file-reading tool that your code serves, declared initially or added through a later system message. Append these two messages after the next user message, and Claude answers afterward:

```json
[
  {
    "role": "assistant",
    "content": [
      { "type": "tool_use", "id": "toolu_app_agents_md_1", "name": "read_file", "input": { "path": "AGENTS.md" } }
    ]
  },
  {
    "role": "user",
    "content": [
      { "type": "tool_result", "tool_use_id": "toolu_app_agents_md_1", "content": "The file's text" }
    ]
  }
]
```

Keep the pair in the history. When the file changes, write the tool call yourself again under a fresh `id`.